Suppose a service authenticates to the Claude API through Workload Identity Federation and has to move between staging and production with no code edits, or has to carry its federation parameters inside its container image. Both needs are met by putting the settings in a named configuration file that the Anthropic SDK understands and that the `ant` CLI reads as well. Claude Platform calls this file a profile.